**Does an individual subscriber have to switch file sending on?**

A wedding photographer pays for Claude's Pro plan. He has heard that Claude can deliver a file to a connected app, and he wants to know whether his subscription includes this or whether it is waiting to be enabled.

Claude's connector file transfers are on for Pro, Max, and Ultra plans. The feature lets a user ask Claude to send a file to a connected app or save a file the app offers. This differs from Team and Enterprise plans, where transfers stay off until an owner turns them on.

On Pro, the photographer can ask Claude to send his shoot schedule to a connected app, provided it uses a directory connector whose developer has added file support. Claude asks before it sends the first file to each app. A colleague on Max or Ultra is in the same position.